When an agent's history collapses to a single summary message partway through a task, every earlier message and all tool results are gone, and work continues from that summary. The sequence starts once token usage crosses the configured threshold: the workflow halts ahead of the next API call, a summary request is added as a user turn, and the reply comes back inside `<summary></summary>` tags. This is SDK-based compaction, carried out automatically by `tool_runner` in the Anthropic Python SDK, version 0.74.1 and up, as the November 24, 2025 Claude Cookbook explains. That cookbook advises server-side compaction instead when using Opus 4.6.